**Q: Why do my `pptxgenjs` bullet lists show two bullets per line and huge gaps between items?**

Each symptom has its own cause, according to Anthropic's `pptx` skill in anthropics/skills. Double bullets come from typing a literal `•` character into the text. Leave it out and set `bullet: true` on each item.

The oversized gaps come from `lineSpacing`. Bulleted paragraphs should be spaced with `paraSpaceAfter` instead.

One more rule applies when the list is built as an array of text items: set `breakLine: true` on every item except the last. A three-item list therefore has `bullet: true` on all three items and `breakLine: true` on the first two only.